Starting a Claude Code cloud session, meaning a session that runs on cloud infrastructure instead of the user's machine, causes Claude Code to create an isolated virtual machine for the work. The user's GitHub repository is cloned into that machine. The environment arrives pre-configured with common development tools and language ecosystems.